# Deciding whether to turn on file checks (beta) in Inference hooks

Inference hooks, available only to Claude Enterprise organizations, hold selected content until the organization's AI security server returns an allow or deny verdict. Prompts and tool calls are checked by default. File checks are a separate, beta part of the feature that covers uploaded files and their Microsoft Purview sensitivity labels (MIP labels). Three questions help an Owner or Primary owner decide whether the server is ready for this beta.

**Can the server take large request bodies?** An HTTP `413` from the server counts as a failure. File failures feed the same circuit breaker as prompt and tool call failures, and a trip stops checks of every kind. With **Send file content** on, either make the server accept the full request size or lower **Largest file size (MB)** until file requests fit.

**Will the server answer prompts as well?** After a trip, Anthropic tests for recovery by sending a background request, starting 3 minutes after the trip and at most about once per minute, provided that no Inference hooks setting has changed. That test is a prompt, so a server meant only for files must still return a valid verdict for it.

**Is the audit detail enough?** The Activity Feed records denied files and, when **Enforce verdicts** is on and **Mode** is **Allow the request**, files that proceeded because no verdict could be obtained. Such a record says that it concerned a file and carries no other file data. A file refused for its size, or refused with no verdict, leaves no record.

When the first two answers are yes and the audit detail is acceptable, the server is a candidate for the beta. In **Shadow mode**, the server receives what was chosen for checking and returns verdicts, and a deny blocks nothing.